**Q: A colleague is in two groups on our Claude Enterprise plan. One group has a plugin hidden, the other has it pre-installed. Doesn't the stricter setting win?**

The opposite is true. When a member's groups have different settings for the same organization plugin, the most permissive one applies. From most to least permissive, the ranking is:

Required > Installed by default > Available to install > Not available

So if Group A sets the plugin to "Not available" and Group B sets it to "Installed by default," your colleague gets it installed by default. "Required" sits at the top of the order, which means a member of any group with a "Required" setting gets the plugin without the option to turn it off or remove it.